**I remember a claim that Claude 3 Haiku gets through a research paper in under three seconds. Did Anthropic really say that?**

It did. Anthropic's customer story about Perplexity, the conversational answer engine, said that Claude 3 Haiku can read a data-dense research paper with charts and graphs in less than 3 seconds. The figure is Anthropic's own claim, and it applies to Claude 3 Haiku specifically. It appeared in the explanation of why Perplexity put Claude 3 Haiku in its free tier, where the story also called that model the fastest and most cost-effective for its intelligence category.